**Holding Linux devices on the Claude Desktop versions you distribute**

Keeping `apt` from installing newer Claude Desktop builds on Linux takes different steps depending on whether the `claude-desktop` package is installed yet. Where it is, look in `/etc/apt/sources.list.d/` and delete `claude-desktop.list` and `claude-desktop-updates.sources` if they are present, in addition to adding the line below. Where it isn't, add only the line, and do so ahead of the install. In both cases the line belongs in `/etc/default/claude-desktop`, a file you create when it is missing:

```
CLAUDE_DESKTOP_ADD_REPO=false
```